**Q: How long does a skill author's check stay valid in legal-builder-hub, and can users see where it was done?**

Two fields in a community skill's `SKILL.md` frontmatter answer this. In the legal-builder-hub plugin, part of Anthropic's claude-for-legal repository, `freshness_window` states how long the author's verification of the bundled reference material is good for. The default is 6 months for regulatory or statutory content and 12 months for procedural or stylistic content.

The second field, `verified_against`, lists the URLs where the author did the verification, so that users can check those sources themselves. A skill bundling a federal regulation might declare:

```yaml
freshness_window: 6 months
verified_against:
  - https://www.ecfr.gov/current/title-16/part-312
```